**Which tunnel calls in the Claude API are deprecated**

Code that lists an organization's tunnels, fetches one, archives one, or reveals or rotates a tunnel's token relies on deprecated operations of the Claude API. The Deprecated label applies to `GET /v1/organizations/tunnels` (List Tunnels) and `GET /v1/organizations/tunnels/{tunnel_id}` (Get Tunnel). It also applies to the `POST` actions `/archive`, `/reveal_token` and `/rotate_token` under `/v1/organizations/tunnels/{tunnel_id}`, which the beta Organization reference names Archive Tunnel, Reveal Tunnel Token and Rotate Tunnel Token.